**Testing a Zoom webhook handler again with an event it already received**

To run a Zoom webhook handler against the same event more than once, a developer can keep every payload as it arrives. Each one is written to disk, and a later test loads a file and feeds its contents to the handler again. This save-and-reload approach is called a webhook replay tool. The advice to build one comes from the Zoom plugin for Claude, which is partner-built and published in Anthropic's knowledge-work-plugins repository on GitHub. It appears in the plugin's testing and development guide, under mock webhook events.